Years before it added Claude, a library catalog vendor had signed up a long list of public libraries. The plan now is a weekend job that registers every one of them with Anthropic, so that a safety action would touch one library's traffic instead of the vendor's whole organization.

Each library gets one Claude API user profile, created with `POST /v1/user_profiles`. The total is no obstacle, because an organization can hold any number of profiles. The pace of creation is what's limited. A job that goes over the rate limit gets a `429` error with a `retry-after` header.

Before running the bulk registration, the vendor should contact its Anthropic account team, who can raise the limit for it. The job should also store each returned ID on the library's record, since the endpoint isn't idempotent and every call creates a new profile.